`TaskCreated` is a hook event in Claude Code that fires when a task is created via `TaskCreate`. It was added in Claude Code 2.1.84, released on March 26, 2026. The two names differ by one letter: `TaskCreate` is what creates the task, and `TaskCreated` is the hook that fires in response.